The credit balance on a self-serve Claude Enterprise plan is one pool of prepaid usage shared by the entire organization. Every member's usage draws from it, so a single heavy user drains credits faster for everyone else. At zero, usage stops for the whole organization until an Owner purchases more credits. For that reason, monitoring and spend limits matter on self-serve plans. Plans purchased through AWS Marketplace differ: they are billed monthly in arrears and don't buy credits upfront.